Allowing the inference, STS, and SSO hosts doesn't cover everything for some Claude Desktop on third-party (3P) deployments on AWS, because the browser has destinations of its own. It needs a path to the AWS access portal (`*.awsapps.com` is an example) and, where one is in use, to the external identity provider. The requirement applies when the provider is Claude Platform on AWS and users sign in with IAM Identity Center.